**Feature spec: an "edit message" button for a coding tutor on Claude Opus 5.6**

*Request.* Learners want to correct a question they asked several turns ago and carry on with the conversation. The tutor calls Claude Opus 5.6 (`claude-opus-5-6`) through the Claude API.

*Risk.* Adaptive thinking, in which the model decides how much to reason, is always on in Claude Opus 5.6. The tutor stores the resulting thinking blocks and sends them back with the history. Changing an earlier turn and then returning those blocks can yield a 400 error. The engineer who builds the button should first read the Claude Platform guide "Preserved thinking" (https://platform.claude.com/docs/en/build-with-claude/preserved-thinking), which gives the reason, and should include an edited-history conversation in the tests.

*Tone reference.* The design team prototyped sample lessons in the Claude apps. The system prompt, or standing instructions, that Claude Opus 5.6 runs with in those apps and on claude.ai can be read at https://platform.claude.com/docs/en/release-notes/system-prompts/claude-opus-5-6. Whoever writes the tutor's own instructions can consult it to see what was in place during the prototype.

*Open question: model choice.* Editing adds requests, so finance asked whether a cheaper model would do.

| Model | Input / output per million tokens | Comparative latency |
| :---- | :---- | :---- |
| Claude Opus 5.6 | $4 / $20 | Moderate |
| Claude Sonnet 5.6 | $2 / $10 | Fast |

Price is one factor of three. "Choosing the right model" (https://platform.claude.com/docs/en/about-claude/models/choosing-a-model) describes how to weigh cost together with speed and capabilities, and the team will use it to settle the question.